The Primary Owner of a Claude Team or Enterprise organization can export the project data and chats of a member who has been removed. Two limits apply to that export. Data retention settings may affect what it contains, and data exports don't include the new version of projects (beta) yet.